**I'm writing a parser before I make my first call. What does the Claude API send back when I fetch a workspace by its ID?**

When Get Workspace (`GET /v1/organizations/workspaces/{workspace_id}`) succeeds, you get HTTP status 200 and a `Workspace` object in JSON. Anthropic's sample response contains eleven top-level fields: `id`, `archived_at`, `compartment_id`, `created_at`, `data_residency`, `display_color`, `external_key_id`, `name`, `tags`, `type` and `user_profile_id`.

For your parser, note that two of them are nested objects in that sample: `data_residency` and `tags`. The other nine appear as strings, for example `"name": "Workspace Name"` and `"type": "workspace"`. This list reflects the sample response, so treat it as an illustration of the shape and not as a full schema definition.